**Idle events after a reconnect (Claude Managed Agents, beta)**

An idle event marks the point where a session thread stopped running. In a session with async tools, the newest idle event might leave out calls that need the client, since a call can wait on the client while its thread is `running`. A reconnecting client therefore follows the usual procedure for reconnecting without missing events and also goes through the calls in the history. It lists the session's threads, then lists each thread's events from the start. The beta header is `managed-agents-2026-04-01`.